**Which URL list a Claude Code HTTP hook is checked against**

When several Claude Code settings files each name permitted HTTP hook URLs, their arrays are merged, and a covered hook must match some pattern in the combined result before it runs. Whether a hook is covered depends on placement: hooks deployed by your organization need the list in managed settings, while other hooks are covered by a list in any settings file. The key holding these arrays is `allowedHttpHookUrls`.